**Identifier table: Claude refusal fallback middleware**

These identifiers all refer to the same beta feature, the client-side middleware that retries a Claude request on a fallback model after `stop_reason: "refusal"`.

| Identifier | SDK |
| --- | --- |
| `Anthropic::BetaRefusalFallbackMiddleware` | Ruby |
| `betafallback.BetaRefusalFallbackMiddleware()` | Go |
| `BetaRefusalFallbackHandler` | C# |
| `BetaRefusalFallbackInterceptor` | Java |
| `BetaRefusalFallbackMiddleware` | Python |
| `betaRefusalFallbackMiddleware()` | TypeScript |
| `RefusalFallbackMiddleware` | PHP |

PHP's is the only identifier without "Beta" in it, although the feature is in beta there too.